`IZoomVideoSDKVideoHelper` is the camera helper of the Zoom Video SDK for Windows, and its reach is limited to the local user's own camera. The Windows API reference in the Zoom plugin of Anthropic's knowledge-work-plugins repository states the limit directly: "Controls YOUR camera. Does NOT control remote users' video." Calling `startVideo()` turns the local camera on and calling `stopVideo()` turns it off. Both methods return `ZoomVideoSDKErrors`.

```cpp
IZoomVideoSDKVideoHelper* video = sdk->getVideoHelper();
ZoomVideoSDKErrors on = video->startVideo();
ZoomVideoSDKErrors off = video->stopVideo();
```